A legal team working in monday.com can have a legal Claude plugin act as an agent within its own workflows, and a finance team can do likewise with its plugin. Converting Claude plugins into specialized teammates this way is, according to claude.com's August 2026 description, the role of monday.com's Pre-built Agents, found in the monday Agents Store.